**Q: We paste a large sales table into the prompt and ask Claude for totals by region. It works, but the input bill hurts. Any alternative?**

Combine the Files API with code execution. You mount the file, Claude computes over it in the code execution sandbox, and only the answer enters the context. For totals by region, a few numbers reach the context instead of the whole table. The same pattern fits other large artifacts that you currently inline in a Claude API prompt.

Skip it when there is nothing to extract or compute. In that case the sandbox round-trip only adds tokens. Sandbox container time also has its own cost: it bills hourly beyond a free allowance, so include it when comparing the two designs.